**Eval and dataset tools in the Raindrop MCP server: which ones?**

Raindrop's MCP server, the plugin listed in the Claude marketplace with the tagline "Monitor your Agent", includes seven tools whose names concern evals (evaluations) and two that concern datasets. On the eval side there are `create_eval`, `create_eval_suite`, `compare_eval_runs`, `delete_eval`, `delete_eval_runs`, `clear_eval_label` and `export_eval_labels`. For datasets, the server has `create_dataset` and `add_dataset_rows`. The two deletion tools are easy to confuse, so note that `delete_eval` and `delete_eval_runs` are separate entries, one named for an eval and one for eval runs.